An extra file such as `docker-compose.egress.yml`, or a project name of your own choosing, changes how you prepare the terminal for a Docker Compose rollback of self-hosted Claude Managed Agents. With extra files in use, the complete list is needed, so `docker-compose.yml` and any `docker-compose.override.yml` count too. That list goes into `COMPOSE_FILE`:

```bash
export COMPOSE_FILE=docker-compose.yml:docker-compose.egress.yml
```

A custom project name is exported separately, as `COMPOSE_PROJECT_NAME`.